**A staging bug: parsing standard input for file references**

A script called through `ant beta:worker poll --on-work` receives JSON on standard input. If it searches that JSON for the file references saved in a session's `metadata`, it finds none, even when the session was created correctly. The session ID is present, and it can be used to fetch the session and read the references there. This is expected in Claude Managed Agents (beta) self-hosted sandboxes: the JSON is the claimed work item, which never carries metadata.